Some Claude Code plugin options need a minimum version, so it helps to check what your own copy supports. To learn which plugin subcommands exist in the version you have installed, run `claude plugin --help` in your shell. To see the complete set of options for a single subcommand, use the pattern `claude plugin <subcommand> --help`, for example:

```bash
claude plugin install --help
```